**The retirement of the earlier Claude Security and the state of moved projects**

Claude Security (beta, Enterprise plans) is Claude's capability for finding vulnerabilities in codebases. Its earlier version was retired on November 23, 2026. That version no longer runs scans, cannot be opened, and offers no export of findings. Most projects were moved automatically to the new experience: their findings were copied to a new project and the original was archived. Some were not moved, including projects that users had archived.

The copy was partial. Findings brought their status, and dismissed or fixed findings kept their note. The owner, members and sharing came along where possible. Five things stayed behind: scan history, the scan schedule, links to fix pull requests, the date a finding was first found, and who dismissed it.

Although the schedule itself was not copied, whether one was active shaped how a project arrived. A project with no active scan schedule arrived paused. Its owner, or anyone with the Full role on it, can click "Resume scans" given access to the repository. Resuming turns on continuous monitoring, meaning that Claude reviews all the code in the project and keeps reviewing it, charged at token cost.

A project whose schedule was on normally began continuous monitoring by itself within a day or two after moving, with the same token-cost charges. "Pause scans" in the project's menu stops it, and the owner or anyone with the Full role can click it. Some scheduled projects arrived paused anyway, for example when another project already covers the same code, so each one is worth checking.